**`claude --resume <session-id>` in Claude Code**

In the Claude Code CLI, `claude --resume <session-id>` reopens the session, meaning a saved conversation tied to a project directory, that carries the given ID. The command works from any directory, so it reaches a session that began somewhere else or one that was moved with the `/cd` command. Claude Code searches for the ID in two stages. It checks the current project directory and that project's git worktrees first, and then it checks every other project on the same machine.

```bash
claude --resume <session-id>
```